While Claude grinds through a long refactor in Claude Code, Sam, a site reliability engineer, often needs to see who is on call tonight. His team's mod has an `/oncall` command, but he has been opening a second terminal because he wants the answer now, in the middle of Claude's work.

The mods API has a registration field for this. Adding `immediate: true` to the `$.command.register` call lets the command run while Claude is working. The registration belongs in the mod's `session.start` hook:

```javascript
on('session.start', async ($, e, next) => {
  await $.command.register({ name: 'oncall', description: 'Show who is on call', immediate: true })
  return next(e)
})
```

The `command.run` hook for `oncall` handles the command as usual. One limit comes with the field: hiding a command's text from Claude with `isTextDisplayOnly: true` requires leaving `immediate` off, so Claude can read what this command prints.